**The `tools` capability in MCP**

The `tools` capability is the declaration by which a Model Context Protocol (MCP) server announces that it supports tools, the operations that language models can invoke. Under specification version 2026-07-28, any server that supports tools MUST declare it. Its `listChanged` field indicates whether the server will emit notifications when its list of available tools changes. This example sets the field to `true`:

```json
{
  "capabilities": {
    "tools": {
      "listChanged": true
    }
  }
}
```